**Building a small CLI in Java on top of Managed Agents. I thought an agent message event would just hand me a string, but I got a list of blocks. How do I reach the words?**

An agent message holds content blocks, and the text sits one level further down. Confirm the event kind with `isAgentMessage()`, walk `content()`, and call `text()` on each block. That call returns an optional value, so `ifPresent` prints the block only when it carries text:

```java
if (event.isAgentMessage()) {
    event.asAgentMessage().content().forEach(block -> block.text().ifPresent(textBlock -> System.out.print(textBlock.text())));
}
```

Two `text()` calls appear. The one on `block` yields the optional text block, and the one on `textBlock` yields what gets printed. The `event` variable is one item from the stream that the Anthropic Java SDK opens with `client.beta().sessions().events().streamStreaming(session.id())`.